**Claude models and Amazon Bedrock**

Claude, the family of models made by Anthropic, can be run through Amazon Bedrock. For a person who asks whether Amazon Bedrock is a way to use Claude, the answer is yes. Anthropic refers to this arrangement as "Claude in Amazon Bedrock."

The Claude Help Center, Anthropic's support site, treats Amazon Bedrock as a topic of its own. Its collection named Amazon Bedrock is described as being about running Claude models through that service, and it holds six articles, each built around one question:

1. What Amazon Bedrock is.
2. How a person gets access to Claude in Amazon Bedrock.
3. Whom an existing user of Claude in Amazon Bedrock contacts with customer support inquiries.
4. How to learn more about the strategic collaboration between Amazon and Anthropic.
5. Where the documentation for Claude in Amazon Bedrock can be found.
6. Which AWS Regions offer Claude models in Amazon Bedrock.

Two of these questions give background, namely the ones on the service itself and on the collaboration between the two companies. The other four are practical, covering access, support, documentation and regional availability.